A `for` loop over model IDs implements manual refusal fallback in the Anthropic Python SDK. Here Claude Haiku 5.5 goes first and Claude Sonnet 5.5 receives the request only after a refusal. A `reasoning_extraction` refusal stops the loop, since it needs a different prompt.

```python
client = anthropic.Anthropic()

for model in ["claude-haiku-5-5", "claude-sonnet-5-5"]:
    response = client.messages.create(
        model=model,
        max_tokens=1024,
        messages=[{"role": "user", "content": "How do I prevent buffer overflows in C?"}],
    )
    if response.stop_reason != "refusal":
        break
    details = response.stop_details
    if details and details.category == "reasoning_extraction":
        break

print(response.model, response.stop_reason)
```

The final line shows which model responded last and why it stopped.